`invalid credential` has two causes that can't be solved by editing the install of a Claude Enterprise MCP tunnel. The first is an archived tunnel. Archiving is permanent, so the way forward is a new tunnel, created with the Helm setup or the Docker Compose setup. The second is a plan or compliance configuration that rules out tunnels. For that cause, contact your Anthropic account team instead of creating a tunnel.